Resumable Messages, turned on with the beta header `resumption-2026-10-08`, lets an application continue a stopped Claude turn by sending back a resumption token. The feature is in beta on both Google Cloud offerings, yet each offering has its own rules. For Claude Models on Google Cloud (Anthropic managed), the concern is timing: a request can end after 30 minutes without a token. For Claude Models on Google Cloud (Google managed), the rules address four other topics: prompt caching, the scope of a token, batch prediction jobs, and message threads.